**`prefix_diff.py` output is identical before and after my patch. I'm confident in the patch, so can I count it as fixed?**

No. In a preserved-thinking migration on the Claude API (Claude Fable 5.2, Claude Haiku 5.5 and the other supporting models), a fix is kept when its attribution line, the diff line describing that one edit to already-sent content, goes to MATCH in the pair diff.

Unchanged output has two possible explanations. One is a miss: your slice of test conversations never exercised that code path, so extend the slice with conversations that do, rather than stretching the claim beyond what you measured. The other is a wrong diagnosis, where the code you patched was not the site making the edit.